A high-volume production workload may fit a lower model class, especially when evaluations show the tasks being completed satisfactorily, whereas a time-consuming, multi-step or previously unsolved task calls for a more capable one. Latency needs also shape the decision, and so does access, as an organization may not open every model class to every role. These considerations of unit economics, task difficulty, latency and access constraints are the four questions Anthropic recommended in its July 24, 2026 article "Claude models explained: choosing the best model for your use case."